**Q: I'm a junior associate trying to match the format of Anthropic's initiating-coverage skill. How long should each executive write-up be, and what goes in it?**

Each bio runs 300-400 words. That length comes from Step 3 (Management Research) of Task 1, Company Research, in the initiating-coverage skill of the equity-research plugin in anthropics/financial-services, and a bio is written for each of the 3-4 key executives. Six items belong in it. Start with the current role and responsibilities, then prior roles and companies for the last 2-3 positions. Add key accomplishments and track record, along with education and credentials. The remaining two items are years of experience in the industry and time at the current company.